To learn which protocol version a request uses and what the client is capable of, an MCP server running revision 2026-07-28 of the Model Context Protocol reads the request's own body. All protocol metadata rides inside the message body, and each request includes both values. They appear in the fields named `_meta.io.modelcontextprotocol/*`.